A paralegal at a small software company has just had Claude assess a competitor's lookalike product name and needs to find the saved write-up. She used `/infringement-triage`, a skill in the ip-legal (IP Counsel) plugin of Anthropic's claude-for-legal repository, and the skill tells Claude where the triage memo belongs. Two conditions decide the location. If matter workspaces are enabled and a matter is active, the memo goes in that matter's folder:

```
~/.claude/plugins/config/claude-for-legal/ip-legal/matters/<matter-slug>/outputs/infringe-<mode>-<subject-slug>-YYYY-MM-DD.md
```

Otherwise it goes in the practice outputs folder, and Claude is told to surface the path so she can see it:

```
~/.claude/plugins/config/claude-for-legal/ip-legal/outputs/infringe-<mode>-<subject-slug>-YYYY-MM-DD.md
```

The mode in the file name is the right at issue, such as trademark or patent, followed by a slug for the subject and the date.